**Moving a Linked billing customer to a different Claude organization**

With Linked billing, part of Claude Platform OAuth (a beta service), your app bills a customer's requests to that customer's Claude organization. The customer has a user profile in your organization, and a connection ties their organization to that profile. To bill a different organization of theirs, you unlink the customer and link them again. The unlink has to come first, because until then the approval page offers only the organization that is already linked.

Plan for a gap in service. From the unlink until you exchange the code of an approval for the other organization, requests that bill the customer are refused. Begin only when someone with the Admin or Billing role in the other organization is ready to approve.

1. Unlink the customer. Skip this step if they have already unlinked your app on their Linked platforms page (platform.claude.com/keys/linked-platforms). A customer can do that at any time and Anthropic doesn't tell you, so check the link status first.
2. Send them to approve again, with the same user profile and the same scope. Have the person approve for the other organization.
3. Replace the earlier `connection_id` with the new one. If you use the customer's OAuth tokens, store the new tokens as well.

The profile then reads **Linked** again, this time through the other organization.

One setting stays behind: the spend cap that the first organization had for your app doesn't carry over to the other organization.